Fatima leads sales enablement at an insurance brokerage where people hold very different jobs. She has been told to bring an AI assistant to all of them, and she needs two things: an order of steps, and a sense of which tasks suit which job.

Anthropic's guide "Building an AI-native revenue organization," announced on September 15, 2026, addresses both. It lays out a three-phase rollout plan for Claude, and the phases are set up, pilot and scale. Alongside the plan, the guide gives the use cases that revenue teams run most, mapped by role. For Fatima, the three phases supply the sequence, with setup coming first, a pilot next and scaling last. The role mapping lets her look up each job on her team and see the use cases that the guide associates with it.